Snowflake tables, Salesforce records, Google Drive files and Slack conversations at Cyera all connect to a single point. According to Joe Tustin, Cyera's Principal Technologist for Applied AI, having one central force sitting between everything, with context on how people work, is what adds so much power. That central point is Claude, which Tustin said is "now the aggregator" for the company.